Code w/ Claude 2026 Tokyo listed demos and office hours as all-day activities on its agenda. The two worked differently. For a demo, an attendee could simply drop by between sessions. Office hours had to be booked, and the agenda told attendees to sign up for them in advance. All times on the agenda were given in Japan Standard Time (JST).